# Glossary: strings you meet while bringing up a Claude Enterprise MCP tunnel

These entries apply to an MCP tunnel in Claude Enterprise whose tunnel stack runs on Kubernetes in the `mcp-tunnel` namespace.

**`relay authenticated`.** A message that the `tunnel-client` container writes to its log. Seeing it tells you that the connect token, the credential that the tunnel client presents, was accepted by Anthropic. Search for it like this:

```bash
kubectl -n mcp-tunnel logs -l app.kubernetes.io/component=gateway -c tunnel-client --prefix --tail=-1 |
  grep -E "relay authenticated|at capacity"
```

**Tunnel domain.** The middle part of a connector's URL. Copy it from the tunnel's page in claude.ai.

**Connector URL.** The address of one MCP server behind the tunnel: route name first, tunnel domain next, server path last. In `https://docs.abc123.tunnel.anthropic.com/mcp`, the route is `docs` and the path is `/mcp`. Servers don't share a connector, so each gets one custom connector of its own.

**OAuth authorization server.** The service that members sign in through. It changes how you add a connector in two situations: it sits inside your network, or its source-IP allowlist shuts Anthropic out. In either one, two questions select the procedure. Does the authorization server have a route on the tunnel? Does it use split metadata?

**`authorization_servers`.** A field in the document that an MCP server serves at `/.well-known/oauth-protected-resource`. It matters when such an authorization server has a route and split metadata. The hostname of that route must be in the list before you use the standard connector steps. Sign-in can fail without it, and the fix is to edit the document.

**`request_host`.** A field on the `request completed` lines in the `mcp-proxy` container's log. Match it against the connector's hostname to find your test call.